**`--reuse-values` and the MCP tunnel Helm chart**

`--reuse-values` is a `helm upgrade` flag that should not be relied on when upgrading Anthropic's Helm chart for Claude Platform MCP tunnels (research preview). Helm deep-merges values, and that behavior can silently fail to remove routes that were deleted from `gateway.config.routes`, the map of route names to upstream MCP server addresses. Keep a complete `values.yaml` and pass it with `-f`:

```bash
helm upgrade mcp-tunnel \
  oci://us-docker.pkg.dev/anthropic-public-registry/charts/mcp-tunnel \
  --version 2.1.0 \
  -n mcp-tunnel \
  -f values.yaml
```